A data analyst, Rafael, exported a long-lived Plugin's history and got exactly 20 rows, although he remembers far more releases than that. Nothing failed, so he wondered whether older entries had disappeared.

Twenty is the default page size. List Plugin Versions (`GET /v1/organizations/plugins/{plugin_id}/versions`), part of Anthropic's Plugins API for Claude Enterprise organizations, has an optional `limit` query parameter that sets the number of items per page. It defaults to 20 and ranges from 1 to 1000. Rafael can ask for larger pages:

```bash
curl "https://api.anthropic.com/v1/organizations/plugins/$PLUGIN_ID/versions?limit=200" \
    -H 'anthropic-version: 2026-10-21' \
    -H "Authorization: Bearer $ANTHROPIC_API_KEY"
```

Since 1000 is the ceiling, a history longer than the chosen `limit` still spans several pages. He reaches the rest by passing the response's `next_page` token as the `page` parameter.